While debugging an integration, Oluwaseun suspects that one code path starts agent sessions without attaching the vault that the other path attaches. He has been adding print statements around the request builder to find out.

He can check the response instead. In Claude Managed Agents (beta), the session object that Create Session (`POST /v1/sessions`) returns has a `vault_ids` field, an array of strings listing the IDs of the vaults attached to the session at creation. A session created with one vault looks like this:

```json
{
  "vault_ids": [
    "vlt_011CZkZDLs7fYzm1hXNPeRjv"
  ]
}
```

When no vaults were supplied, the array is empty. Oluwaseun logs `vault_ids` from the response of each code path. The path that returns `[]` is the one that sent no vault, and the other shows the ID he expected.